Before sending anything, a subtitle-translation tool measures how many tokens each film script contains. Its developer figures that measuring changes nothing, so she gives the tool's service account `roles/claude.viewer`. The counting call isn't allowed.

On Claude Models on Google Cloud (Anthropic managed), the Claude API reached through a Google Cloud project, Claude Viewer is a read-only IAM role. It holds every `get` and `list` permission on workspace resources and nothing more. Counting tokens and sending messages both come with `roles/claude.user` (Claude User), the lowest predefined role that includes them. Since the tool counts tokens and then sends the translation requests, this grant on the project covers both:

```bash
gcloud projects add-iam-policy-binding my-project-id \
  --member="serviceAccount:my-app@my-project-id.iam.gserviceaccount.com" \
  --role="roles/claude.user"
```

A new grant can take a moment to apply.